**Fork mode in Claude Code**

Fork mode is the Claude Code behavior that lets Claude start a fork on its own. A fork is a subagent that inherits the entire conversation so far rather than beginning with a fresh context. Fork mode is on by default from Claude Code v2.1.302. In an interactive terminal session, the default applies earlier, from v2.1.232. It can be turned off by setting `CLAUDE_CODE_FORK_SUBAGENT` to `0`.